A Claude Code user who wants to see only their own prompt, a work summary one line long, and the response has a view for exactly that. Starting with version 2.1.269, one of the tips shown with Claude Code's spinner points users toward it. The command that the tip recommends is `/focus`.